**Where a self-hosted Agent Proxy gets credentials in Claude Tag**

Claude Tag is Claude working in Slack. Sessions in a self-hosted environment run on runners inside your network, and they use the connectors an admin adds only through a self-hosted Agent Proxy. That proxy can add a credential to a session's request from three sources, and each one handles the secret differently.

*The secrets file.* The proxy keeps a file of entries. Each entry names the place to read a secret from, such as a file, an environment variable, AWS Secrets Manager or Google Cloud Secret Manager, and lists the hosts the secret may be sent to. The proxy does the reading itself. A credential uses an entry by referring to the entry's id.

*The proxy's own cloud identity.* On AWS or Google Cloud, the proxy can sign requests or obtain tokens as itself. It doesn't send that identity's credentials to Anthropic, with two exceptions that both involve a response to the session: a service repeats a token, or a call made with the identity returns credentials.

*Your organization's settings.* Here Anthropic stores the credential, and what the proxy receives depends on the kind:

| Kind saved | What the proxy gets |
| :- | :- |
| Static secret (bearer token, password, AWS secret access key) | The secret, when a request needs it |
| Private key or Google Cloud service account key | Only a token made from the key, with a lifetime the provider sets; the key stays with Anthropic |
| OAuth sign-in as a bundle credential | That service's access token |

With the first two sources, the proxy obtains the secret or token on its own side. With the third, the credential is held by Anthropic and the proxy receives a secret or a token from there.